**Step 1 of programmatic tool calling: generate an API from MCP schemas**

Generating a programmatic API is the first step of programmatic tool calling, where the model writes sandboxed code that calls Model Context Protocol (MCP) tools. The host reads each server's tool definitions and produces typed functions from each tool's arguments and its optional `outputSchema`. When that schema is present, the host can produce precise return types such as `LogEntry` in this TypeScript example:

```typescript
interface LogEntry {
  timestamp: string;
  message: string;
  level: string;
}

function logging_getLogs(input: {
  level: "error" | "warn" | "info";
  since: number;
}): Promise<{ entries: LogEntry[] }> {
  return mcp.callTool<{ entries: LogEntry[] }>("logging_getLogs", input);
}
```